**The comparison lists everything and concludes nothing**

Aisha manages a regional sales team for a fleet-tracking company. She asked Claude to "compare our features with Acme's" and passed the resulting table to her reps. They complained that it showed two columns of features without saying who comes out ahead on any of them.

The fix lies in the wording of the prompt. A competitive comparison prompt for Claude should request a verdict instead of a list. Aisha rewrites hers in Claude Cowork to include this sentence:

```
Build a structured comparison: where we win, where they win, and where it's a draw.
```

Those three categories force a position on every row. Each feature has to land as a win for her company, a win for the competitor or a draw, which is what a neutral feature dump leaves out.